The Zoom Meeting SDK and the Zoom Video SDK are compared side by side in the meeting-bots guide of the partner-built Zoom plugin (anthropics/knowledge-work-plugins). The Meeting SDK joins Zoom meetings, offers full meeting features, and is listed for meeting bots and recording. The Video SDK joins Video SDK sessions, offers core video features, and is listed for custom video apps and telehealth.